The first operations hire at a three-person company receives a link to a startup guide from her chief executive. She did not found the company, so she wonders whether the guide was meant for someone in her seat or only for the people who started the business.

The guide is Anthropic's "The founder's playbook: Building an AI-native startup," published on May 14, 2026, and Anthropic names two audiences for it. Its best practices were written for founders deciding how to architect their company around AI from day one. They were also written for the early operators helping those founders get there. An operations hire at a company this young belongs to the second group, so the playbook's exercises, frameworks, and prompts for using Claude are addressed to her as well as to the founders.